Telemetry under the HIPAA settings example in the anthropics/claude-code repository goes to the organization's own collector as OpenTelemetry metrics and events, without raw API bodies, tool content, tool details, or prompt and response text. Claude Code's traffic passes through the organization's proxy, while `/install-github-app`, `/feedback`, the feedback survey and error reports are switched off. The file's `env` block sets all of this. Its managed values overwrite the shell in terminal sessions, but the launch environment wins for a session started by Claude Desktop or a runner.